Thinking budgets, sampling parameters and prefill are all rejected by Claude Opus 5.6 in Messages API requests. The first two matter for migrations from Claude Opus 4.6, Claude Opus 4.5 and Claude Opus 4.1; the sampling parameters are `temperature`, `top_p` and `top_k`. Prefill, which means ending `messages` with an assistant turn that the developer has already started, is an added concern when the starting model is Claude Opus 4.5 or Claude Opus 4.1.